Diego's script fetches model-specific coding rules from a slow internal server whenever his Claude Code session changes models. Sometimes Claude's first reply after the change shows no sign of the rules, yet the second reply follows them.

That delay comes from how Claude Code handles a slow `PostModelSwitch` hook, the handler that runs after the session's model changes (v2.1.251 or later). Its output normally travels to Claude with the next request after the switch. Once Diego sends his next prompt, the hook has five seconds to finish. If it is still running after that, Claude Code sends the request without the output and attaches the output to the following request. The rules arrive one request late. To have them in the first reply, Diego needs the script to finish within five seconds of that prompt, for example by reading a local copy of the rules.